`CLAUDE_CODE_GATEWAY_MODEL_DISCOVERY_TIMEOUT_MS` and `CLAUDE_CODE_WORKFLOW_MAX_CONCURRENT_AGENTS` are two environment variables added in Claude Code 2.1.269, and each one adjusts a limit. The first extends the timeout for model discovery against an LLM gateway's `/v1/models` endpoint, which defaults to 3 seconds. The second accepts a value from 1 to 256 and raises the number of agents that the Workflow tool may run concurrently in one run. It is meant for inference-bound fan-outs.